Not every event in a streamed Claude Messages API response advances the message. Scattered among the events that open, update and close content blocks, there might be events whose whole payload is `{"type": "ping"}`. Their count is not fixed, so a client that reads the raw server-sent events should not depend on how many appear or where they fall. These are `ping` events, sent under the SSE event name `event: ping`.